Requests that worked all month on the Claude API can stop once spending meets a limit the organization chose. Over the Claude Code workspace's limit, which is checked separately, Claude Code requests may see a 429 with `retry-after`. The usual response identifies a workspace limit with text starting `You have reached your specified workspace API usage limits`, and otherwise starts `You have reached your specified API usage limits`. Both messages arrive with status 400 and the type `invalid_request_error`.